**Q: Why does tax-season-organizer check my country before anything else?**

Both of its paths are built on US federal tax: self-employment tax, the federal bracket table, and the 1099-NEC and W-9 forms. For that reason the skill, part of Anthropic's Small Business plugin, opens with a Step 0 that comes before the choice between the quarterly estimate and year-end 1099 prep. Claude reads the `Country` value from the `## Business context` block, and if no value is there, it asks the owner. A US business then continues to mode selection, while any other country stops the US math.